Twelve is the largest number of hooks of a single event that Claude Code runs simultaneously under a limit introduced in release 2.1.302. Hooks beyond that count are made to wait until their turn comes. Anthropic's changelog lists this as a change in behavior, and it names two kinds of hook as the ones affected: prompt hooks and agent hooks.